# How to limit what a TypeScript Agent SDK session picks up from the machine

By default, a `query()` call in the Claude Agent SDK for TypeScript follows the CLI defaults and loads all settings sources. These steps narrow that down.

1. **Turn off filesystem settings.** Pass `settingSources: []` to disable user, project, and local settings. This doesn't remove endpoint-managed policy, which loads regardless. Server-managed settings are also fetched when the session authenticates with an organization credential on an eligible configuration.
2. **Supply your own settings.** The `settings` option accepts an inline object, a path to a settings file, or an inline JSON string. It fills the flag-settings layer of the precedence order, and `applyFlagSettings()` changes it at runtime.
3. **Pin the MCP servers.** With `strictMcpConfig: true`, the session uses what you pass in `mcpServers`. It ignores project `.mcp.json`, user settings, plugin-provided MCP servers, and claude.ai connectors. The default is `false`.
4. **Choose tools.** Give `tools` an array of names, or `{ type: 'preset', preset: 'claude_code' }` for Claude Code's default tools. The behavior of built-in tools is configured separately through `toolConfig`.
5. **Choose skills.** The `skills` option limits the main agent's skills to a list of exact names, or enables every discovered skill with `'all'`. When you also pass `tools`, add `'Skill'` to that list. Agent SDK v0.3.221 or later throws an error for malformed or wildcard-form names before the Claude Code process starts.

```typescript
import { query } from "@anthropic-ai/claude-agent-sdk";

for await (const message of query({
  prompt: "Run the test suite",
  options: {
    settingSources: [],
    settings: "./agent-settings.json",
    strictMcpConfig: true,
    mcpServers: {},
    tools: ["Bash", "Skill"],
    skills: "all",
  },
})) {
  console.log(message);
}
```